Kwame triages issues for an open-source library. He pastes long bug reports into Claude Code, and because reporters write things like "just delete the cache folder," he wraps each one in homemade banners reading "this part is quoted, not from me."

Claude Code already draws that distinction for collapsed pastes. A paste of more than 800 characters or more than three lines turns into a `[Pasted text #N]` placeholder in the prompt. When Kwame submits, Claude sees the content behind each placeholder marked as text that was pasted from somewhere else rather than typed by him.

The marking isn't guaranteed, though. Pastes can reach Claude unmarked, for example in the first session after an install. If Kwame has just installed Claude Code on a new machine, he shouldn't count on the marking in that first session.